**Q: A teammate mentioned a "Claude Security" plugin for Claude Code. I've never used it. What does it actually do with my code?**

A: The Claude Security plugin sets a team of agents to work on your codebase as security researchers. They map the architecture, build a threat model and hunt across every component. Each finding is then verified independently before it is allowed into the report. Fixing is an optional second step: if you want, the plugin turns the confirmed findings into suggested fixes, which arrive as targeted patch files. You review those patch files yourself and apply them when you choose.